**The `--check` flag of `build-report.mjs`**

`--check` makes the full report viewer, `build-report.mjs`, flag common trace-format mistakes in a flow without rendering the report. A flow is one run of the claude-api skill's eval hill-climbing workflow (`/claude-api hillclimb`), and traces are its recorded conversations. The flag is a full-viewer feature. With the script path relative to the skill's base directory:

```
node shared/evals/report/build-report.mjs <flow> --check
```